**Finding the outcome, timing and cost of a hosted agent's turn**

To learn whether a turn succeeded, how long it took and what it cost, read the final message before `event: done` in the stream from the "Hosting your agent" cookbook's Python Claude Agent SDK server. The outcome appears in `subtype` (for example `"success"`), `is_error` and `stop_reason` (for example `"end_turn"`). Timing is in `duration_ms` and `duration_api_ms`, cost in `total_cost_usd`, and token counts in `usage`. It also carries `num_turns` and `session_id`. This is the SDK's result message.